Copies of tool inputs and outputs that sit on your own infrastructure with a self-hosted sandbox are under your control, to keep or erase. Session transcripts in Claude Managed Agents (beta) remain until deleted, because a session is a stateful resource. As for coverage programs, Managed Agents currently qualifies for neither a HIPAA Business Associate Agreement (BAA) nor Zero Data Retention (ZDR), apart from the ZDR exception for self-hosted Managed Agents under Legacy ZDR.